**Asking `claude-opus-5-6` a question from Python with OpenAI's client**

Suppose a Developer API key is stored in the `ANTHROPIC_API_KEY` environment variable and the goal is a translation from `claude-opus-5-6`. The Python script imports the client with `from openai import OpenAI`, sets `base_url` to the Claude API endpoint, and sends one `system` message and one `user` message:

```python
import os

from openai import OpenAI

client = OpenAI(
    api_key=os.environ.get("ANTHROPIC_API_KEY"),
    base_url="https://api.anthropic.com/v1/",
)

response = client.chat.completions.create(
    model="claude-opus-5-6",
    messages=[
        {"role": "system", "content": "You translate English to French."},
        {"role": "user", "content": "The train leaves at noon."},
    ],
)

print(response.choices[0].message.content)
```

The last line prints the reply. Anthropic's OpenAI SDK compatibility layer is what makes this call work.